Model switches, where a router or fallback hands a running conversation to a different model, need checking in Messages API applications that adopt Claude Haiku 5.5. After the switch, the application should go on sending the conversation's whole history. Developers should also be aware that certain switches drop the reasoning the conversation has built up, while others do not.